Amara leads a small engineering team and is following the Claude Academy course "Building with the Claude API". When she creates her Anthropic API key, she leans toward making it cover the whole company, reasoning that wider access can only be more convenient.

For the course, that choice causes a mismatch. A key for the whole organization needs an extra header, an additional piece of information attached to the request, and the course doesn't send it. In the Scope field of the Claude Console's Create key dialog, she should choose Default workspace instead. The dialog opens from the API keys page with Create key, and Scope may or may not appear depending on her organization and role.